"Give me the cheapest sonnet" might sound like a request for an older release, but on the Claude API it resolves to the same ID as "latest sonnet" and "newest sonnet". Every attribute phrasing of that kind, along with the plain word "sonnet" and the description "balanced", leads to Claude Sonnet 5.6, written in requests as `claude-sonnet-5-6`.